**Denial reasons in the Decision & Notification subskill**

Decision & Notification, Subskill 2 of the Prior Authorization Review skill in Anthropic's anthropics/healthcare GitHub repository, tells Claude how to explain a denied request. Each reason has to be specific: "Cite exact criteria not met with policy references". A policy reference points to the coverage policy against which the request was reviewed. The subskill also lists vague denial reasons as a common mistake to avoid, and it gives "not medically necessary" as its example of wording that should not be written.